**`ANTHROPIC_DEFAULT_OPUS_MODEL`, `ANTHROPIC_DEFAULT_SONNET_MODEL`, `ANTHROPIC_DEFAULT_HAIKU_MODEL`**

These three environment variables pin the model versions that Claude Code uses. The pins from the Google Cloud's Agent Platform setup keep working when Claude Code reaches that platform through an LLM gateway, meaning a proxy that your organization operates between Claude Code and the model provider. The Haiku variable has an additional effect: setting `ANTHROPIC_DEFAULT_HAIKU_MODEL` moves background tasks, such as session titles, to the model it names.